**A plugin marketplace for devices without git (Claude Desktop)**

Machines that have no git can still get plugins from an allowed marketplace in Claude Desktop. The administrator hosts a manifest named `marketplace.json`, packages the plugins as zip archives, and the app fetches over HTTPS. Instead of `repo`, `ref` and `path`, which play no part here, the entry gives the address of the manifest in a field called `url`. This kind of marketplace arrived as a beta in v1.32352.0 (2026-08-17), and it is selected by setting `source` to `url` in an `allowedPluginMarketplaces` entry.